A webhook delivery can drop or time out while a self-hosted Claude Managed Agents worker (beta) is still running tool calls, and that must not cancel the work item. A Python handler avoids the problem by moving the queued work into its own task, separate from the request:

```python
task = asyncio.create_task(run_queued_work())  # drains the work queue
try:
    await asyncio.shield(task)
except asyncio.CancelledError:
    return {"status": "shutting down"}, 503
return {"status": "ok"}, 200
```

Finished work produces 200 with status "ok", and a `CancelledError` produces 503 with "shutting down". What keeps the request's cancellation away from the task is `asyncio.shield`.